**Q:** We accidentally created a duplicate user profile for a customer, and linking it fails with "This organization already has an active connection." How do we untangle that?

**A:** That `user_profile_already_linked` error in Claude Platform linked billing (beta) means the customer's Claude organization is connected through another of your profiles. On your [User profiles page](https://platform.claude.com/customers/user-profiles), find another profile of this customer that shows as **Linked**. Anthropic doesn't show which organization a profile is linked to, so confirm with the customer that the linked organization is theirs.

Once you've found it, choose one path: bill the customer through that linked profile, or unlink it and send the customer to approve again with the profile that was refused.